After your organization moves your work to its own server, or when you finish an import or export, Claude Desktop may show you a list of items by name, in a notice following the move or on the last screen. These items were left behind because they are tied to their tasks on your computer. Ask Claude to create each one again. The list contains the Cowork reminders you requested, a feature of deployments that use the organization's own model provider.